The **New seat tier** button, at **People > Tiers** in the Claude for government organization admin portal, opens the form for creating a self-managed tier, which is a seat tier that the organization defines itself. Creating, editing, and deleting these tiers is possible only if the tenant has allowed organizations to manage their own seat tiers. When the button is missing, a tenant administrator can turn that setting on. If the setting is already on, contact your Anthropic representative.